A food-truck ordering assistant on Claude Sonnet 5 must tell the model, turn by turn, which dishes have sold out. The note is a single changing sentence, and the developer does not want it to spoil the discount on the unchanging instructions.

Prompt caching reuses the prompt prefix up to a cache breakpoint, the marker for where cached content ends. The note belongs at the end of the newest user turn, after the last breakpoint, where it leaves the cached prefix untouched. Anthropic measured that placement on August 18, 2026, on a 20-issue triage job with Claude Sonnet 5 and the 5-minute cache. A 25-token status line there averaged $0.59 USD per run across three runs ($0.55 to $0.61 USD), and a later re-run gave $0.61 USD. At the front of the system prompt, the same line averaged $4.24 USD.